**Our Anthropic webhook says a storage bucket "recovered." The payload is tiny. Is my regular workspace API key enough to look up details?**

Use an Admin API key or an access token with the `org:admin` scope instead. Organization webhooks (beta, Claude API) name the customer-owned storage bucket in `data.id`, which starts with `estrg_`; the Admin API calls such a bucket External Storage. The handling is the same for `external_storage.recovered` and `external_storage.failed`: return a `2xx` status to the delivery first, and only afterward fetch the bucket, with `data.id` in the path.

```http
GET /v1/organizations/external_storage/estrg_01SDCCSbTxrXDpWc1phhtcfK
anthropic-beta: efs-2026-10-01
```

That `anthropic-beta: efs-2026-10-01` header is required on this request.